**`domains`, `server_api` and `acme` in `oidc-discovery-provider.conf`**

`oidc-discovery-provider.conf` configures the SPIRE OIDC Discovery Provider, which serves the OIDC discovery document and JSON Web Key Set (JWKS) over HTTPS for `discovery`-mode Workload Identity Federation with the Claude API.

```text
domains = ["oidc-discovery.prod.example.com"]

server_api {
    address = "unix:///run/spire/sockets/private/api.sock"
}

acme {
    email        = "platform@example.com"
    tos_accepted = true
}
```

`domains` has to include the hostname from SPIRE Server's `jwt_issuer`. `server_api` gives the address of SPIRE Server's API socket. `acme` configures the provider's built-in ACME support for terminating TLS; a load balancer that terminates TLS in front of the provider is the other option.